Switching off the Security posture page in claude.ai takes two steps for a member allowed to do so. Open **Organization settings** and choose **Security posture**, or go to https://claude.ai/admin-settings/security-center; the page that loads has a different title, **Security Center**. Then open the actions menu, which is at the end of the page's header row. Keep in mind that calls to the Compliance API's Security posture endpoint get a 404 for the organization from then until the page is back on. The menu command is labeled **Turn off Security Center**.